**Questions and answers: "Stop babysitting your AI and start orchestrating it"**

*Where does this line come from?*
It is the pitch for a session listed on Anthropic's Code with Claude site. The listing sits on claude.com at the path `/code-with-claude/session/sf-rearchitecting-your-workflows-with-claude-code`.

*Which product is the session about?*
The session concerns Claude Code, which Anthropic's description of it calls "the agent."

*What does the session cover?*
According to the listing, it walks through workflows. Anthropic's exact wording is "A walkthrough of the workflows Claude Code engineers use to get the most out of the agent."

*Whose workflows are they?*
The listing attributes them to Claude Code engineers, so the session is presented as a look at how those engineers themselves work with the agent.

*What change does the pitch ask for?*
It names two ways of relating to an AI and asks the audience to trade one for the other. The audience is told to give up babysitting the AI and to take up orchestrating it, and the walkthrough of engineers' workflows is the content Anthropic pairs with that pitch.